**Q: I freelance and signed up for the Claude Console by myself. I'd love to script my monthly cost numbers. What's the path from here?**

Start by setting up an organization. An individual Claude Console account can't create an Admin API key, so first open the Organization settings page in the Console (`platform.claude.com/settings/organization`) and set one up there.

As a Claude Console organization, you can then call the Usage and Cost Analytics API, which is in beta. It accepts a Console Admin API key or another Admin API credential, for example an access token with the `org:admin` scope. The figures you want come from `GET /v1/organizations/analytics/cost`, which reports historical cost in USD.